**`DELETE /v1/compliance/apps/chats/{chat_id}`**

`DELETE /v1/compliance/apps/chats/{chat_id}` on `api.anthropic.com` deletes one chat through the Claude Enterprise Compliance API. The deletion is permanent and can't be undone, and the Compliance Access Key must hold `delete:compliance_user_data`.

```bash
curl --fail-with-body -sS -X DELETE \
  "https://api.anthropic.com/v1/compliance/apps/chats/claude_chat_01H5CWunD7RpVJ5bHa8RCkja" \
  -H "x-api-key: $ANTHROPIC_COMPLIANCE_ACCESS_KEY" \
  -H "anthropic-version: 2026-10-21"
```

The endpoints that delete files, project documents, and projects use this same pattern with a different URL.